Agent Skills, the reusable capabilities for Claude that are made of files and folders, are presented by Anthropic as a way to package what a company knows. The material that Anthropic lists is the company's procedures, its best practices and its institutional knowledge. Anthropic gives two aims for packaging it this way: teams work consistently, and new members get expert-level results from day one.